Three saved agents make up a nonprofit's grant-writing assistant: a lead, a funder researcher and a budget drafter. When it came time to start a job, the developer went looking for a parameter that accepts all three IDs.

A multiagent session in Claude Managed Agents (beta) is created by naming just the lead agent. Add `vault_ids` when any agent needs credentials for an MCP server. With the Python SDK:

```python
session = client.beta.sessions.create(
    agent=lead_agent.id,
    environment_id=environment.id,
    vault_ids=[vault.id],
)
```

The helpers come from the lead's own configuration. It delegates as needed to the agents in its `subagents.predefined_agents` list, here the researcher and the drafter. It can also delegate to inline agents, unsaved ones that it defines while handing out work, unless `subagents.inline_agents` is disabled. These settings belong to the `multiagent_20261001` type, which Amazon Bedrock does not offer.